**Whose words count as "what I asked for" when the server weighs a tool call? There's a lot of text in a session that I didn't write.**

Under the `auto` permission policy in Claude Managed Agents (beta), your intent is what you post in `user.message` events. That content can lead the server to allow a call it would otherwise deny. It has limits, since the server evaluates some calls as high-risk no matter who asks.

Four kinds of content are not counted as intent: tool results, fetched webpages, MCP server responses, and messages between session threads. Excluded from intent doesn't mean invisible, though. The server can still read that content as part of the session, and what it says can influence a later decision.